**`workspace.repo.host`, `workspace.repo.owner`, `workspace.repo.name`**

The `workspace.repo` fields in Claude Code's status line JSON, which your script receives on stdin, identify the repository by parsing the `origin` remote. They are absent outside a git repository and also when no `origin` remote is configured. For a gitlab.com project nested in subgroups, `owner` is the full namespace path with slashes, such as `"group/subgroup"`.

```json
{
  "workspace": {
    "repo": {
      "host": "github.com",
      "owner": "anthropics",
      "name": "claude-code"
    }
  }
}
```